To tell telemetry records apart by origin, a Claude for Government administrator can attach labels, for example the name of the agency or of the environment, to each record that any product sends to the collector. Lists from different levels do not merge. If an organization inherits an agency label and then sets its own list, it must include that label again to keep it, and the same holds for a group. These labels are entered in **Telemetry resource attributes**, which starts unset.